**Q: I'm new to shell scripting. I created an agent with the `ant` CLI and stored its ID in a variable, but the value has quote marks around it. How do I get the bare ID?**

Add `-r` alongside `--transform`. In Anthropic's `ant` CLI for the Claude API, `--transform` picks a value out of the response with a GJSON path, and `-r` (long form `--raw-output`) prints a string result without its quotes, the same way jq does. Together they give you a clean scalar for command substitution:

```sh
AGENT_ID=$(ant beta:agents create --name "My Agent" --model '{id: claude-sonnet-5-6}' \
  --transform id -r)
```

Here `--transform id` selects the new agent's `id` field and `-r` strips the quoting, so `$AGENT_ID` holds only the identifier. The `beta:` prefix is there because agents are a beta resource.